**Common needs in a scripted Claude Code run, and the flag for each**

Scripts that call Claude Code non-interactively with `claude -p` often have one of three needs, and each has a matching option. When the output should be structured, add `--output-format`. When certain tools should be approved automatically, name them with `--allowedTools`, for example `--allowedTools "Read,Edit,Bash"`. When the run should carry a conversation forward, pass `--continue`.